**A strong server certificate under a weak or expired CA**

Pairing a sound RSA 4096-bit server certificate with a 1024-bit RSA certificate authority (CA), or with a CA past its end date, does not satisfy MCP tunnels on Claude Platform (research preview). Each of the two certificates is held to the rule separately: currently valid, keyed with RSA of 2048 bits or more or ECDSA of P-256 or larger, and signed with SHA-256 or stronger. This shared rule is part of the certificate requirements for self-issued PKI; the setup component meets it automatically.